**Can Claude remember which system I picked as a household's book of record, so the estate brief doesn't ask me again next session?**

Claude can't save it, but you can. After you answer, the estate-and-tax-brief skill in the Claude for Financial Advisors plugin has Claude open its reply with an offer to save the choice, before its first read of the system you named, even if your answer also gave it a different name to search. You paste this into **Settings → General → Instructions for Claude**:

"For the [household] household, treat [system] as the book of record for [data type]. Don't ask me to choose again for this household."

The skill states that Claude can't write those settings, so it must never offer to save the choice itself or say that it has.